**Designing retry logic for schema output from Claude**

A parser that receives half a JSON object, or none, from Claude through the OpenAI SDK compatibility layer should throw that result away. The recovery is a resend with more room, meaning a larger `max_tokens` or `max_completion_tokens`. An endless loop is the wrong design: when the resend ends the same way, retries should halt, and the developer should compare prompt and schema to confirm that they request identical keys and values. The signal that starts this handling is `finish_reason: "length"` on a request that set `response_format`.